A procurement officer at a wealth management firm has been asked to find out what it would cost to give the research desk Claude with direct links to its market data providers, and what rolling it out would involve. He isn't sure where to ask.

The product in question is Claude for Financial Services, which includes Claude Enterprise with specialized capabilities for financial analysis. He has two routes to pricing and implementation details: he can contact Anthropic's Sales team, or he can visit the AWS Marketplace. If the research desk raises other questions about the product along the way, those go to the Sales team. His estimate should also account for the second requirement for using the data provider connectors, which is that the firm holds valid licenses to connect to the providers it chooses.